**Claude Docs and plan usage limits**

Claude Docs counts toward the usage limits of your Claude plan, like the rest of your work with Claude. The feature is available on Free, Pro, Max, Ultra, Team, and Enterprise plans. How much of the limit a request uses depends on its size. A larger request, such as having Claude draft a long doc from several sources, uses more of the limit than a typical message does.